**How to build a Claude Design prototype with Claude Code**

Claude Code can open a prototype made in Claude Design. The engineer then works from the actual artboards (the individual screens on the design's canvas) and the components in them, not from a screenshot. The steps depend on where the design was made.

**Prepare the design**

1. Give each artboard and component a clear name. Claude Code reads those names in the design.
2. Record decisions in notes on the artboards. If the settings screen uses tabs and the team rejected a sidebar, a note should give the reason, because Claude Code can read a note placed there.

**Path A: the design was made in Claude Code**

1. Stay in the session where you created the design.
2. Ask Claude to build it.
3. If you leave and return later, open the design from Artifacts. The button next to Share reopens the session that made it.

**Path B: the design was made somewhere else**

This path covers designs started in a conversation on the web or in the desktop app, or from Artifacts in the sidebar.

1. Give the engineer edit access to the design.
2. The engineer starts Claude Code inside the repository.
3. The engineer pastes the design's link and asks Claude to implement it.

The difference is in how the build reaches the design. Path A continues or reopens the session that produced it, while Path B brings it into Claude Code by link, with edit access granted first.